To join or start a Zoom meeting through the Meeting SDK's Web Client View, an app needs its Meeting SDK Client ID and Secret, a signature/JWT produced on the backend, and the meeting's `meetingNumber` and password. Flows in which a host starts the meeting may also call for a credential called a ZAK. This list is the credentials step of the Meeting SDK Web Client View 5-Minute Preflight Runbook in the Zoom plugin from Anthropic's knowledge-work-plugins GitHub repository.